**Q: Setting up Cloud Run to call the Claude API through federation. Do I have to hunt down a key URL for the issuer?**

Probably not. A Workload Identity Federation issuer defaults to `jwks.type` `discovery`, in which Anthropic locates the keys itself. It fetches `<discovery_base or issuer_url>/.well-known/openid-configuration`, reads `jwks_uri` from that OIDC discovery document, and downloads the JWKS (the public signing keys) from that address.

The mode suits an identity provider that serves a standard OIDC discovery document on the public internet. Most managed providers support it, including Cloud Run, EKS, GKE, GitHub Actions, and Entra ID. Add the optional `discovery_base` only when the discovery URL differs from `issuer_url`. If discovery is absent or internal-only but the JWKS is public, `explicit_url` is the mode to use.